**Finding which groups have Claude Code managed settings**

To learn which RBAC (role-based access control) Groups in an organization carry Claude Code managed settings, and how they rank, one Claude API request is enough. Its results run from highest precedence downward, so the first entry is the top-ranked group among those with settings. The request is a beta Organization endpoint named List RBAC Group Claude Code Managed Settings:

```
GET /v1/organizations/claude_code/managed_settings/rbac_groups
```